Expert threat analysis that had taken 5 hours was cut to 7 minutes at one cybersecurity company, and the AI-driven analysis agreed with that company's senior security experts 95% of the time. The company was eSentire. Anthropic cited these results on December 9, 2025, among its practical examples in an article on how enterprises are building AI agents.